The phone number associated with a Claude account is fixed once it has been verified, and there isn't a way to change it. For that reason, a person creating a Claude account should complete phone verification with a number they expect to have access to long-term.